**Pointing Claude at different files in a project's repository**

The files and folders you chose when you added a GitHub repository to a Claude project aren't fixed. If you want Claude to read a different part of that repository, the GitHub integration lets you revise the selection. With the project open, pick the repository within the project knowledge, mark the files and folders Claude should read, and confirm the change with **Update**.